The `tunnel-setup` Secret should be deleted first when you retire a setup token that was stored for a Kubernetes install of a Claude Enterprise MCP tunnel. This removes the stored copy but leaves the token valid, so an Owner still has to revoke it afterward. Don't remove `certificates.setupTokenSecret` from that install's values; later upgrades and syncs work even though the Secret is gone.

```bash
kubectl -n mcp-tunnel delete secret tunnel-setup
```